Darnell, an IT administrator at a logistics firm, saved a warehouse system's password for his Claude Tag sessions and got a success response. He suspects a typo and wants to read the value back to compare.

Neither step works the way he expects. The beta Create Bundle Credential endpoint of the Claude API, `POST /v1/organizations/claude_tag/bundles/{bundle_id}/credentials`, stores a secret on a Claude Tag Bundle without trying it against the outside service. A successful response therefore says nothing about whether the warehouse system accepts the password.

No response returns the secret either. Header values of `bearer` credentials, the `username` and `password` of `basic` credentials, the `key` of `gcp_service_account_key` credentials and the `private_key` of `oauth2_jwt_bearer` credentials are never returned. For his `basic` credential, the returned `auth` object shows only this:

```json
{"type": "basic"}
```

Darnell has to check the password against his own copy.